Sending one million input tokens and receiving one million output tokens costs $6 at base rates on Claude Haiku 4.5: $1 for the input and $5 for the output. The same volume costs half as much, $3, when it is submitted through the Batch API, since batch requests to Haiku 4.5 are 50% off on both the input side and the output side.